The Zoom plugin's Android Lifecycle Workflow sets a condition on local media for Android apps that use the Zoom Video SDK. Step four of its operational sequence says: "Start local camera/mic only after successful join." The camera and microphone on the device should stay unstarted until the app has joined the session successfully. This page is part of the Video SDK skill in the Zoom plugin for Claude, held in the partner-built folder of Anthropic's knowledge-work-plugins repository.